**Summary, full note and exact text in progress updates**

A progress update block (Claude API beta, on supported models such as Claude Sonnet 5.6) returns a summary of the note Claude wrote between tool calls. The summary is normally a sentence or two, but applications should not rely on that length. Passing the block back in a later request gives Claude the complete note. For text that the user must see exactly during a turn, code being one example, provide Claude with a tool that sends the user a message.